**Does a managed `crossSessionInbound` value always win in Claude Code?**

*Our admins set `crossSessionInbound` to `accept` in managed settings. I assumed managed beats everything, so I can't block messages from other sessions in my repo, right?*

You can. `crossSessionInbound`, which controls whether Claude Code delivers, holds, or discards incoming messages such as a `SendMessage` from another session, is valid in user, project, local, and managed files. A project's files may block more than the managed, `--settings`, or user value, though never less. A stricter value in `.claude/settings.local.json` takes effect even over managed settings and the `--settings` flag, so put this there:

```json
{
  "crossSessionInbound": "refuse"
}
```

The reverse fails: if your admins had chosen `refuse`, no project file could loosen it to `accept`.